`context_window`, `inference_geo`, `speed` and `model` are row fields in the legacy Claude Enterprise report `GET /v1/organizations/analytics/cost_report` (scope `read:analytics`), each null unless its dimension is in `group_by[]`. `context_window` is the pricing tier `0-200k` or `200k-1M`, `inference_geo` is `global` or `us`, and `speed` is `fast` or `standard`. `model` is a name such as `claude-opus-5-5`, in the form the `models[]` filter accepts. Grouped rows can still hold nulls: `context_window` when no tier applies (code execution), `inference_geo` when the region is unset (rows that `inference_geos[]=not_available` matches), and `model` for code execution or some flat fees.